Ingrid handles vendor budgets at a software company that already has a commitment with Anthropic. The security team has asked for CrowdStrike's AI security analyst, and she wants to know whether that existing commitment can count toward it.

It can. CrowdStrike® Charlotte AI™, the Claude-powered agentic security analyst for CrowdStrike's Falcon platform, is available through the Claude Marketplace, and an organization with an existing Anthropic commitment can apply that commitment to the purchase. The condition is having such a commitment in place, which Ingrid's company does. To proceed, she can use the "Request to buy" option on the Charlotte AI listing, which also invites buyers: "Contact our team to find the right path for your organization."